Naming conventions at a ride-sharing company favor lowercase words with hyphens, so a developer plans to store the model gateway's key as `gateway-key`. The key is for a driver-onboarding agent on self-hosted Claude Managed Agents, installed on Kubernetes with the server chart.

That name won't fit, because the name takes capital letters, digits, and underscores. It must also be the name that `env` gives in the `credentials` block of the server's settings:

```yaml
inference:
  credentials:
    supplier: env
    env: { var: LLM_GATEWAY_KEY }
```

With these settings, the key goes into the `cma-server-upstream` Secret under `LLM_GATEWAY_KEY`, and the server chart then passes that variable to the servers. The Secret has another name if the server values file has `earlierNames: true`. The chart refuses a name that it or the server uses for something else, such as `HTTPS_PROXY`, so pick one that is dedicated to the gateway key.